**Q: Which hooks and UI elements does Replay Theater use for its command and its viewer?**

For the command, the Replay Theater mod for Claude Code registers the slash command `/replay` from `session.start` and handles it in `command.run`.

For the viewer, it draws a `Pane` containing `Button` elements with hotkeys, which is how you step through the last turn's edits. There is also a fallback to the `AbovePrompt` band, the strip above the prompt: if the terminal can't place a pane, the replay is drawn there instead. The mod's README says this fallback is untested, because both widths that were tried, 80 and 120 columns, placed the pane. These are listed among the patterns that the mod demonstrates.